**Mode 1 (Initialise) of the entity-compliance skill**

Mode 1, Initialise, is the part of the entity-compliance skill in Anthropic's claude-for-legal corporate-legal plugin that builds the filing tracker. It runs when no tracker exists, or with `--rebuild` to regenerate it from scratch. Its first step reads the entity table under `## Entity Management` in `~/.claude/plugins/config/claude-for-legal/corporate-legal/CLAUDE.md`. If the org chart upload at cold-start populated that table, the skill uses it directly; otherwise Claude is told to ask the user to run the cold-start module or provide the entity list.